A shell command issued by an agent in self-hosted Claude Managed Agents is picked up by a separate program that polls for work and runs shell and file tools in one of your sandboxes. That program is a worker. The component it polls leaves those tools alone, and instead serves the API, runs the agent loop, stores data, and calls the inference provider that hosts the model. That component is the server, `cma-server`.